Responder n/N or mean±SD for each arm, plus the placebo-adjusted difference and its confidence interval, is the form that headline results take on a trial card in the Clinical Trial Forecast skill. The same slot may hold the trial's expected readout in place of results. The field reads:

```
headline results per arm (responder n/N or mean±SD, placebo-adjusted difference with CI) or expected readout
```

It is part of the `card_markdown` format in the `trial_checklist_condense` prompt.